One hard-coded list of five spending levels is shared by every Claude model in a genealogy research assistant, and a new teammate asks whether that list is safe to reuse. It may not be. Effort, the setting for how many tokens Claude spends on a response, has five levels in Anthropic's comparison example (`low`, `medium`, `high`, `xhigh` and `max`), but some Claude models do not offer all of them. The Effort page of the Claude Platform documentation lists the models that support `max` and `xhigh`, and that list is the place to check each model. The teammate should keep a separate set of levels per model and remove any level that a model lacks before passing values to `output_config={"effort": effort}` in the Anthropic Python SDK's `client.messages.create`.